With many skills installed in Claude Code, a rarely used one can lose its description, leaving Claude without the keywords for connecting your request to it. Names are never removed, and the skills you use most keep their full text, since descriptions are cut from the least-invoked skills first. The cause is a character limit, scaled at 1% of the model's context window, on what Claude Code calls the skill listing: the names and descriptions loaded into context.